# Code Review: Windows Secret Helper for the Claude Desktop Box Connector

**Context.** Claude Desktop on third-party inference connects to Box with an OAuth client that a Box admin creates. Box's token endpoint requires the client's secret, and the Enterprise Admin Console keeps secrets only for Google Desktop-app clients, so every device provides the Box secret through a client secret helper script. This draft was proposed for Windows, to be copied into each user's home folder:

```bat
@echo off
echo Getting Box secret
echo YOUR_BOX_CLIENT_SECRET
```

**Output format.** The script must print the JSON object `{"clientSecret": "…"}` and nothing else on stdout. The draft adds a status line and prints a bare string. Replace it with:

```bat
@echo off
echo {"clientSecret":"YOUR_BOX_CLIENT_SECRET"}
```

**Location.** Save it as a `.cmd` file such as `C:\Program Files\Corp\box-mcp-secret.cmd`. It belongs on every device, delivered through device management into a folder that only administrators can change. A user's home folder does not meet that condition.

**Secret handling.** Even the corrected version embeds the secret, which exposes it to anyone who can read the file. Where the Windows devices have a secret store or vault CLI, have the script read the value from there and print the same JSON object.

**Console impact.** A managed MCP server entry in the Enterprise Admin Console holds a single script path. If the fleet also includes Macs, this Windows path cannot serve them. Create one entry per operating system, for example `Box-Windows` and `Box-macOS`.